**Q: The papers Claude pulls up through the bioRxiv connector have DOIs. That means they've been peer-reviewed, right? I want to report on one.**

No. Preprints that Claude retrieves through the bioRxiv connector are NOT peer-reviewed. bioRxiv and medRxiv put them through basic screening for plagiarism and non-scientific content, and that screening is not peer review. A preprint receives a DOI so that it can be cited, and version control tracks its revisions over time, so the manuscript can change after it is first posted. Before you report on a study, ask Claude to check its status. The connector's `get_preprint` tool returns whether the preprint has since been published in a peer-reviewed journal.